API tracing is the server-side half of OpenTelemetry support on Claude Platform. The Claude API sends OpenTelemetry spans to your observability platform for each model request and each tool use that it runs. Combined with the spans emitted by the Anthropic SDK, these let OpenTelemetry trace Messages API requests, tool uses and Managed Agents sessions.